`issue_42.json` is the mock bug report in the orchestrate example data that the Claude Managed Agents cookbook `CMA_orchestrate_issue_to_pr.py` hands to its agent. The report concerns a Unicode bug, illustrated by `Café Culture` turning into `caf-culture`. It is vague enough that the agent has to read code. The file lives in `managed_agents/example_data/orchestrate` in the anthropics/claude-cookbooks repository, alongside the rest of the mock maintainer workflow.